**The Limits of the client-intake Skill in a Law School Clinic**

Anthropic's claude-for-legal repository includes a legal-clinic plugin for law school clinics, the institutions where law students, supervised by clinical professors, provide free legal services to people who can't afford representation. One of its skills, client-intake, is run as `/legal-clinic:client-intake`. It structures the intake conversation with a new client, spots issues, and writes up a formatted summary. The skill's instructions also name four things that it does not do, and each one assigns work to a person.

The first concerns case acceptance. The skill does not decide whether the clinic takes a case. The student analyzes the matter, and the supervising professor makes the decision.

The second concerns conflicts of interest, such as an opposing party whom the clinic represents or has represented. The skill flags conflicts for the professor and does not resolve them.

The third concerns advice. Claude is told not to advise the client during intake. In the skill's words, "Intake is gathering; advice comes after analysis and professor review."

The fourth concerns the status of the write-up. The intake summary is not a final document. It is a starting point that the student reads, corrects wherever something has been mischaracterized, and uses as the base for an analysis.

These limits match the plugin's stated design principle: "It accelerates the non-educational parts. It preserves the analytical work." Claude handles information-gathering and structuring, the student handles correction and analysis, and the professor handles acceptance and receives the conflict flags.